Over a weekend, Ben wrote sixty lines that split an incoming token apart, decode it, and check its signature. It passes his tests, and he plans to ship it in front of his photo-library tools.

His server is an MCP server protected by OAuth 2.1 over HTTP. In that setup it is a resource server: it validates access tokens and doesn't issue them. MCP's guidance for such servers is not to write your own token validation. Ben should replace his code with well-tested libraries for three jobs: signature checks, claims validation, and authorization decisions.

Using a library doesn't remove the need to confirm that each check is made. With the MCP TypeScript and Python SDKs, for example, tokens are validated in your verifier, and the SDK doesn't check the token's audience, so the verifier has to check `aud`.